Ravi is trimming a container image to make it smaller. None of his company's repositories use Python, so he is about to delete it from the package list. Colleagues also talk to Claude in Slack channels, and those sessions run on this same image.

The image is the runner for a Claude Code self-hosted environment, which runs sessions on the company's own infrastructure and is in public beta on Team and Enterprise plans. The Slack channel sessions are Claude Tag sessions, and Anthropic's control plane supplies hooks to them that run `python3`. One of those hooks has Claude post its reply in Slack.

So Ravi keeps `python3` installed and on `PATH`. Any runner image that serves Claude Tag sessions needs it there, whatever languages the repositories use.